**The pod already depends on Azure Identity: is a token request still needed?**

No hand-built request to Microsoft Entra's token endpoint is needed when an Azure Kubernetes Service (AKS) workload already uses the Azure Identity client library. The library handles the Entra exchange from the same environment variables a custom request would use, namely `AZURE_TENANT_ID`, `AZURE_CLIENT_ID` and `AZURE_FEDERATED_TOKEN_FILE`. The token it produces feeds the Anthropic SDK's identity token option, called `identity_token_provider` in Python, and the SDK exchanges it for Claude API access. The credential to use is `DefaultAzureCredential`, with `api://<APP_ID>/.default` as the scope and the audience app registration's client ID as `<APP_ID>`.